A customer who has a discount is advised by Anthropic to speak with their account representative before starting with the Claude API through Google Cloud Marketplace. Such a customer should also know what the Marketplace subscription does: it sets up a distinct Anthropic organization for the Google Cloud project, separate from whichever ones the company may already hold. Both points apply to the listing for Claude Models on Google Cloud (Anthropic managed).